**The `content` list in a Python `complete` result**

`content` must be a valid list in each result whose `resultType` is `"complete"`, when a Python MCP server handles Claude file uploads with the low-level `Server` in `mcp` 2.3.0. If that list is missing, the SDK can drop `isError`, and a refusal then looks like a success. The rule applies to servers that implement the experimental extension `io.modelcontextprotocol/files`. In a refusal, the list holds a sentence that the user can act on.

```python
{
    "resultType": "complete",
    "isError": True,
    "content": [{"type": "text", "text": "This tool doesn't take a file's data in the call."}],
}
```